`mail.recipients` (`CMA_MAIL__RECIPIENTS`) is a required list with no default on a self-hosted Claude Managed Agents server. Each address in it receives every alert, and each recipient can see the others. Entries are bare addresses, with no display name attached.

```yaml
mail:
  host: smtp.example.com
  from: cma-server@example.com
  recipients:
    - oncall@example.com
    - platform@example.com
```

Here both `oncall@example.com` and `platform@example.com` get all alerts.